"One of my analysts is getting an error." That is the whole first message a Claude Team plan Owner is about to send to Anthropic's support, and it would probably earn a list of questions instead of a fix. When reporting an issue to Claude support on behalf of someone else, the first message should include:

- the affected person's work email address
- any error messages or screenshots
- when the issue started

Supplying these at the start avoids an extra round of questions. That matters because Claude support is asynchronous: a specialist investigates and replies later in the same conversation, so each missing detail costs another exchange. The Owner should ask the analyst for a screenshot and a start time before opening the support messenger.